People on a Pro, Max, Ultra, Team, or Enterprise plan can run Claude Code on a remote machine that they manage, starting from the Claude Desktop app. Those five plans are the ones that Anthropic listed when it made the feature generally available. The feature is found in Claude Desktop's Code tab and is named SSH sessions.